**Enable Claude Tag in Slack**

**Enable Claude Tag in Slack** is the switch at the top of `claude.ai/admin-settings/claude-tag`. Claude Tag runs `@Claude` in the Slack workspaces paired with a Claude organization, and turning this switch off shuts it down for the whole organization: every channel and direct messages too. That reach separates it from the Team plan's **Respond in channels** switch, which leaves one-to-one direct messages from members with a connected Claude account working.